An IDE plugin author has taught his Model Context Protocol (MCP) client both to show input forms and to offer links for users to open. Servers keep sending forms, but never a link. His requests contain this line:

```json
"io.modelcontextprotocol/clientCapabilities": { "elicitation": {} }
```

That line explains the symptom. In MCP protocol version 2026-07-28, clients declare the elicitation modes they support in the `elicitation` capability of each request, and servers must not use any other mode. Elicitation, a server's request for user input, has two modes: form mode, where the client builds a form from a schema, and URL mode, where the user opens a URL from the server. An empty object (`{}`) declares form mode only. To declare both modes, he sends:

```json
"io.modelcontextprotocol/clientCapabilities": {
  "elicitation": { "form": {}, "url": {} }
}
```

The declaration belongs in each request, so his client includes it on retried calls too.